**Restricting sign-in while still managing settings in the console**

An administrator may want Claude Desktop to accept standard sign-in only for one organization and to disregard inference providers that users add in the app, without giving up the Enterprise Admin Console as the place to manage settings. The key for this is `forceLoginOrgUUID`, deployed through device management in a machine-level managed profile. Update devices before deploying it: versions of Claude Desktop older than 2.37337.0 respond to the key by ignoring the admin console.